stdio and Streamable HTTP are the two main transports for a server built with FastMCP, the official MCP Python SDK's high-level framework, and the Python guide in Anthropic's mcp-builder skill (anthropics/skills repository) says when to select each. The stdio transport suits command-line tools, local integrations and subprocess execution. The Streamable HTTP transport suits web services, remote access and multiple clients.